**What `add_results` assumes about the last message**

`add_results`, in the sample Python async tool loop for the Claude Messages API, assumes that the last message contains nothing but tool results, and it rebuilds that message. This works because the program sends a single user message, at the start:

```python
messages: list[MessageParam] = [{"role": "user", "content": "Run the tests of the api package and tell me what failed."}]
```

For further user messages, store the user's text apart from the results. Then let `add_results` assemble each `user` message, with the tool results first and the text after them.